**Server-side Auto mode checks and Manual mode**

**Server-side Auto mode checks** (`inferenceGatewayAutoModeServerChecks`) is the Claude Desktop setting that an administrator turns off to stop Claude tab sessions in **Manual** mode from asking the model provider for a safety review through an LLM gateway. Those requests exist in version 19.28495.1 or later. With the setting at `false`, shell commands in **Manual** mode run with no review and, by default, no approval prompt, as in earlier versions. The change takes effect once each user quits and reopens Claude Desktop.